An empty file name on an upload made with the Anthropic Go SDK means the `io.Reader` gave the SDK no name to use. Files from disk don't have this problem: the value from `os.Open()` reports its path, and the Claude API receives whatever follows the final `/`, so `/path/to/file.json` is sent as `file.json`. That works because such a file has a `Name()` method. The SDK looks for either that method or one called `Filename()` on the reader.